**Pull request reviews that ask despite an allow rule**

Kenji leads a mobile team and had every GitHub tool allowed with `"*"`, yet Claude Desktop now stops for approval before writing each pull request review. His configuration isn't broken.

For `managedMcpServers` entries with `server: "github"`, Claude Desktop v4.29.0 (2026-10-27) made `pull_request_review_write` ask before every call, whatever the entry's `toolPolicy` says. Where Claude can show no prompt, the call is refused. `toolPolicy` can still block the tool, so his administrator's choices are a prompt each time or no access.

That release also updated the connector to github-mcp-server v2.0.2. Its new tools that make changes ask before every call unless `toolPolicy` allows them by name or with `"*"`. Kenji's `"*"` rule therefore covers those new tools but not `pull_request_review_write`.